**Timeline: the research behind the clinical-note-extract assertion scheme**

The clinical-note-extract skill, published in the healthcare plugin of Anthropic's anthropics/healthcare GitHub repository, classifies findings in clinical notes by `presence`, `temporality` and `experiencer`. Its reference file, `assertion-classes.md`, credits the following work for that design.

- **2009.** The ConText orthogonal-axes model is cited to Harkema, Dowling, Thornblade and Chapman, *J Biomed Inform.* 2009;42(5):839-51. The skill's three independent axes are this model.
- **2010.** The i2b2/n2c2 assertion task of this year uses a flat 6-class label.
- **2011.** The citation for the i2b2 2010 assertion classes is Uzuner, South, Shen and DuVall, *JAMIA.* 2011;18(5):552-6. The skill includes a deterministic projection to these classes for benchmark compatibility.
- **2014.** Mowery et al., CLEF 2014, is the first of two citations for the ShARe/SHARPn schema, which operationalizes the ConText model.
- **2015.** Elhadad et al., SemEval-2015 Task 14, is the second citation for ShARe/SHARPn.

The same reference file makes two claims about where the model fits among other tools and standards. It states that the three-axis model is the output shape used by cTAKES, MedSpaCy, Amazon Comprehend Medical and Google Healthcare NLP. It also states that the model maps directly to SNOMED CT situation-with-explicit-context attributes, and it lists three of them by identifier: 408729009 finding context, 408731000 temporal context and 408732007 subject relationship context.